To resume a paused bedtime-story session, a Go app reloads Claude's earlier chapters from storage and fills in a message struct for each, setting the speaker and the blocks. Those literals break on the Claude API's Go SDK v2 (API version `2026-10-21`), where `MessageParam` is a union with one pointer field per role.

```go
// v1
anthropic.MessageParam{
	Role:    anthropic.MessageParamRoleAssistant,
	Content: blocks,
}

// v2
anthropic.MessageParam{OfAssistant: &anthropic.AssistantMessageParam{
	Content: blocks,
}}
```

The child's requests go in `OfUser`, which holds a `*UserMessageParam`, and a system message goes in `OfSystem`, which holds a `*SystemMessageParam`. `Role` is left out of the literal, because each of these types marshals its own role. `BetaMessageParam` follows the same pattern. The JSON that v2 sends matches v1, apart from the order of the keys in a beta system message.